**Which Sonnet model became the Claude Code default on September 28, 2026**

A 1M context window, $2/$10 per million tokens (Mtok) and cache reads at $0.20/Mtok described the model that took over as the default Sonnet on the Anthropic API when Claude Code 2.1.284 shipped on September 28, 2026. The cache read figure applied to this one model and is not a general rate for all Claude models. That new default was Claude Sonnet 5.5, identified as `claude-sonnet-5-5`.